A science editor worries about AI models stating things that are not true. He recalls that Anthropic's GitHub course on prompting had a chapter about the problem and wants to find where it sits.

It is Chapter 8, Avoiding Hallucinations, in Anthropic's Prompt Engineering Interactive Tutorial. That chapter opens the Advanced level, which has two chapters. The second is Chapter 9, Building Complex Prompts (Industry Use Cases). The appendix, Beyond Standard Prompting, follows them and closes the table of contents.

Both Advanced chapters consist of a lesson and exercises, and the course intends learners to reach them after the seven Beginner and Intermediate chapters. The editor will find them in `anthropics/prompt-eng-interactive-tutorial`, whose README warns that the tutorial is no longer maintained, was written for retired models, and will be archived on or after December 21, 2026.